**Worked example: sizing a repository audit of 600 files**

An engineer wants a Claude Managed Agents (beta) agent to audit a repository for calls to a deprecated internal function, and says that nothing may be missed. The agent has `workflows` enabled in a `multiagent_20261001` block, so it can start a dynamic workflow run, a job it plans and divides among other agents.

*When to run.* The system prompt names the large task and the small one. It avoids "always use a workflow run", since every agent in a run spends tokens.

*Whether to review.* Parallel reading followed by combining delivers speed and coverage. Quality rises when every item is reviewed. This job is an audit and completeness was stressed, so a second agent should review each file, including the unflagged ones, and anything that fails review is redone and reviewed again.

*What review costs.* It adds roughly one more agent per item. With one agent per file, 600 files need about 1,200 agents, which could go over the run's limit of 1,000. Each agent therefore takes several files. Had the engineer wanted a cheap or fast scan, the review would be left out.

*How long to allow.* The engineer estimates an hour of work. The default lifetime is 24 hours, and a requested limit should be a few times the estimate and below 24 hours.

```text
You audit code. When asked to scan a whole repository, start a workflow run. Check one or two files yourself, without a run. In a run, give each agent several files. Then have a second agent review every file, not only the flagged ones, and look for what the first one missed. Anything that fails review is redone and reviewed again. Give the run a four-hour time limit.
```